# How an Owner creates an MCP tunnel and connect token in claude.ai

This how-to is for an Owner or Primary Owner of a Claude Enterprise organization. You do the claude.ai steps, and an engineer deploys the tunnel stack, either on a Linux host with Docker Compose (working in bash or zsh) or on Kubernetes with Helm.

## Before you start

Confirm that your Anthropic account team has given the organization access to MCP tunnels, that you are on the Enterprise plan, and that your location is in a supported region. Check that API key creation is on as well. Without it, you can't create the tunnel's tokens.

Look at any tunnel that already exists. A **Beta** badge, the label **Beta token**, or a missing **Connect tokens** section marks a research preview tunnel. In that case, read the guidance on upgrading from research preview first.

## Steps

1. Open **Organization settings > Tunnels** and click **Create tunnel**.
2. Type a name. Choose it carefully, because renaming isn't possible later.
3. On the tunnel's page, find **Connect tokens** and click **Create connect token**. A connect token is what a tunnel client connects with.
4. Name the token and pick a lifetime under **Expires in**.
5. Copy the token now, since it appears only once, and write down its expiry date so that it can be tracked.
6. Copy the **Tunnel ID**, which begins with `tnl_`, and the **Domain**, which has the form `abc123.tunnel.anthropic.com`.

Treat the connect token as sensitive. Any tunnel client that connects with it can receive any request for the tunnel.

Ask the engineer which certificate option they chose, because that decides whether you also create a setup token.